`hold_key` is an action in the computer toolset of the Claude Messages API, with the input type `ComputerHoldKeyInput`. It holds down a key or key combination for a specified time. The `text` field gives the key or combination, using the same key syntax as the toolset's `key` action. The `duration` field is measured in seconds and has a maximum of 300.

```
ComputerHoldKeyInput
  duration: number   (maximum: 300)
  text: string
```